**Do certificate lookups need different access?**

Mei leads a small platform team and looks after the credentials that its infrastructure pipeline uses. The pipeline already works with tunnels through the Anthropic Terraform provider. A colleague now wants to read details of the CA certificates attached to those tunnels, and Mei asks whether that means arranging another kind of credential.

The provider's documentation for the `anthropic_beta_tunnel_certificate` data source answers by reference: the API accepts the same credentials and organizations as for `anthropic_beta_tunnel`. Credentials that are accepted for `anthropic_beta_tunnel` are therefore accepted for the certificate data source too, and the same holds for which organizations are accepted. Mei should check the `anthropic_beta_tunnel` requirements and apply them to both.

The provider is in public beta and runs with access to her Anthropic credentials. Its only official source address is `anthropics/anthropic`, and a provider installed from any other address could read those credentials.